To "reset" the Claude workspace behind its recipe-scaling feature, a bakery-supply app copies the organization's request limit into the workspace's own setting. The numbers match today, yet the workspace still holds a stored value of its own.

The Rate Limits API distinguishes the two actions by the `value` of each entry in the `limits` array sent to `POST /v1/organizations/workspaces/{workspace_id}/rate_limits/{rate_limit_id}`. Any integer of zero or more is stored as the workspace's override for that limiter type, even one equal to the organization's number. Only `null` removes the override, after which the workspace inherits the organization's value again. The correct reset body is:

```json
{ "limits": [{ "type": "requests_per_minute", "value": null }] }
```

Sending `0` would not reset anything; it stores an override of zero. The call needs Admin API credentials, takes effect within about an hour, and is unavailable on Claude Platform on AWS.